Does batch processing on Claude Platform force one inference location on every item? It doesn't. The location is chosen request by request, so a single batch can hold US-only requests alongside globally routed ones. Only two values exist, `"us"` and `"global"`, and only Claude 4.6 and later models accept them. The Batch API takes the choice through `inference_geo`, the same data residency parameter that the Messages API uses.